**One linked user profile per customer organization (Claude Platform Linked billing, beta)**

Linked billing on the Claude API bills a customer's Claude organization for requests that your app sends, through a connection between that organization and one of your user profiles. Each organization can be linked by only one profile. If your product already keeps a user profile for every person, and several of those people work for the same customer, Anthropic recommends creating an additional profile that represents the customer's organization. That additional profile is the one to link.